**Domain lists sent in a multiagent session tools update**

New `allowed_domains` and `blocked_domains` lists have a wider effect in a Claude Managed Agents (beta) multiagent session than other tool settings do. When a session tools update sets them on the web tools of the agent that the session runs, every other agent in the session gets them too, beginning with its next turn. Nothing else carries over. The other agents keep their enabled tools and permission policies, and changing those means updating each agent and then starting a new session. Java and PHP write `allowedDomains` and `blockedDomains`; C# and Go write `AllowedDomains` and `BlockedDomains`.